`model: :"claude-opus-5-6"` names the model as a Ruby symbol, written with a colon and quotes, in the Anthropic Ruby SDK's streaming example for the Claude API. The same request sets `max_tokens: 64000` and sends one user message whose content is "Write a haiku". All three arguments go to `client.messages.stream`, which returns the stream object.

```ruby
stream = client.messages.stream(
  model: :"claude-opus-5-6",
  max_tokens: 64000,
  messages: [{ role: "user", content: "Write a haiku" }]
)
```